"Which agreements are still out there waiting on someone to act?" asks the office manager of a small dental practice. He has several supplier contracts in DocuSign and wants to find the pending ones for review.

In the contract-review skill of Anthropic's Small Business plugin, the first step is a listing call through the DocuSign MCP connector. The tool is `getEnvelopes`, and it is filtered by status. Two statuses mark envelopes awaiting recipient action, `sent` and `delivered`, so those are the values the skill uses:

```
Tool: getEnvelopes
Params: { status: "sent" }  // or "delivered"
```

Passing `{ status: "sent" }` lists envelopes in the sent state, and passing `{ status: "delivered" }` lists those in the delivered state. Either way, the result is a list of envelopes whose contracts are still pending.